The Skills Over MCP Working Group, the Model Context Protocol (MCP) group that maintains the Skills extension, has a default start time of 9:00 AM Pacific for its weekly Tuesday Working Session. That hour is a default and not a fixed rule: a session may occasionally be scheduled earlier so that it better accommodates non-US time zones.